**Our request builder is strictly append-only, I checked every line. So thinking blocks can't be getting invalidated, right?**

They still can, because the request may change after your code builds it. Models with preserved thinking, such as Claude Fable 5.2, require the earlier conversation to match what each thinking block's signature recorded. A proxy, an SDK middleware or a serializer can alter that history in transit, even on a replay that left your hands unedited.

`drop_block_probe.py --self-test` exposes this. Its second request is an honest replay that should return `input_transformations: []`. If it reports a drop instead, stop: something in the probe's path is already editing the history. Treat that as finding number one of the migration, and save both replay responses for the report.